The `https://sts.amazonaws.com/` claim appears in AWS STS web identity tokens and holds `aws_account`, `org_id`, `principal_id`, and any `request_tags` that the caller passed. In Workload Identity Federation (WIF) for the Claude API, an Anthropic federation rule can match on these values for finer control than role ARN and audience give. That matching is written as a Common Expression Language (CEL) `condition`.